A Claude Haiku 5.5 response that holds no text and reports `stop_reason: "max_tokens"` can mean that thinking consumed the whole allowance. This can happen even in Messages API requests that leave `thinking` unset, since adaptive thinking is on by default for the model. Choosing a lower effort level reduces the thinking, and a larger limit leaves space for it. The underlying rule is that thinking tokens count toward `max_tokens`.